# Worked Example: Deploying a Python MCP Server at `https://mcp.example.com/tools`

A team has an OAuth-protected Model Context Protocol (MCP) server built with the Python SDK on the authorization tutorial's example (protocol revision 2026-07-28). It serves plain HTTP on localhost.

**Route.** The public path is `/tools`, so the team sets the `streamable_http_path` argument of `mcp.run` to match. The TypeScript example would change its `app.all` path, and the C# example reads the path from the URL.

**HTTPS.** Clients must use HTTPS, so a load balancer on another machine terminates TLS and keeps the original `Host` header. Had the proxy been on the same machine, the server would keep listening on localhost, with only its accepted hosts and origins changing.

**Hosts and origins.** The team passes `host` to `mcp.run`, plus a `TransportSecuritySettings` object as `transport_security`:

```python
from mcp.server.transport_security import TransportSecuritySettings
```

| Setting | Entry | Rule |
| - | - | - |
| `allowed_hosts` | `mcp.example.com` | Must equal the `Host` header exactly, including a port if it has one. |
| `allowed_origins` | `https://app.example.com` | Must include the scheme. |

Ending an entry with `:*`, as in `mcp.example.com:*`, accepts any port. Changing `host` while omitting `transport_security` leaves both headers unchecked.

**Audience.** The server has `validate_token_resource` set (TypeScript's counterpart is `expectedResource`), so the SDK compares its URL with the `resource` value returned by the team's token verifier. The SDK doesn't check the token's audience, so the verifier tests `aud` before returning `resource`.

**Sessions.** Revision 2026-07-28 has no sessions. This server supports only that revision and ignores `Mcp-Session-Id`. If it later accepts older clients, a session ID must never serve as proof of the caller's identity.